**`budget`: where to set it and in what unit**

`budget` places a spending limit on a run in Claude Managed Agents (beta). It should be set on each session and on each deployment, with a cap sized to what you expect a run to cost. The amount is given in cents, which makes "500" equal to $5. The C# and Go SDKs name the field `Budget`.